A support desk lead at a software firm wants to change who gets paged next when the first responder doesn't answer. He asks whether the integration between Claude and his company's paging system has a tool for that, or only one for viewing the current setup.

The tool list of the PagerDuty connector in the Claude marketplace answers him. Most areas on it have both a browse tool and a manage tool, as with `browse_incidents` and `manage_incidents`. Four tools appear without a manage counterpart:

- `browse_escalation_policies`
- `browse_users`
- `browse_change_events`
- `browse_activity`

Escalation policies are among those four, so the connector lists a tool for browsing them and no matching tool for managing them. The same holds if the support lead later asks about users, change events or activity: each has only a browse tool on the PagerDuty connector's list.